# Worked Example: One Week with IP Allowlisting on Claude Enterprise

A design firm on a Claude Enterprise plan wants Claude used only from its office and its VPN. It chooses IP allowlisting, the Enterprise-only feature that restricts access to approved IP addresses.

**Monday.** Priya, the IT administrator, compiles all the necessary CIDR ranges, which are blocks of IP addresses, and shares them with the firm's Anthropic Contact. The Anthropic Support team is the other route she could have used. The ranges are added to the account's allowlist, and the feature is enabled.

**Tuesday.** In the office, staff open their chats, projects and artifacts, including Claude Docs. These are now available only from allowlisted addresses, and so are artifact links shared within the organization.

**Wednesday.** Tom follows an internal artifact link from a café network with his VPN off. The café's address isn't on the allowlist, so he sees an access-denied message instead of the artifact's content. Thinking he has been blocked in error, he contacts Priya, because the IT administrator is the person to go to in that case. She explains that the block is correct.

**Thursday.** Priya learns that a client opened an artifact the firm had shared externally. This is expected behavior, since artifacts shared outside the organization aren't limited by the allowlist. Wanting artifacts kept behind it, she goes to Organization settings > Artifacts and turns off External sharing and Email invitations outside your organization.

**Friday.** One artifact is still reachable from outside. The firm had allowed that artifact for external sharing individually, and artifacts allowed that way stay available outside the allowlist.